**Which widths a designer should mock up**

Sofia is preparing mockups for a library catalog that will sit next to the chat in Claude. Before drawing anything, she asks the developer how much horizontal room she gets.

The catalog is an MCP App, and the place beside the chat is Claude's side panel, on the web and in Claude Desktop. Two widths matter for a view, which is one rendered instance of the app's UI. The side panel opens at about half the width of the chat area by default, and its minimum width is about 320 pixels. Sofia draws one mockup for each.

Users can drag the panel's edge, so the developer reads the actual size from `hostContext.containerDimensions` and lays out again on each `hostcontextchanged` event. The side panel isn't available in every organization or conversation, so the catalog should also work without it.